A systems analyst named Wei is reviewing a colleague's draft configuration for linking Claude for Education with Canvas LMS. He notices one web address pasted into two separate fields and flags it as a possible copy-and-paste slip.

The repetition is correct. The configuration is the Developer Key for the Claude LTI, the LTI 1.3 integration between Claude for Education and Canvas, created by a Canvas administrator under Admin -> Developer Keys. Two of its fields take an identical value:

- **Redirect URIs:** `https://claude.ai/lti/launch`
- **Target Link URI:** `https://claude.ai/lti/launch`

Wei can clear the flag once he has confirmed that both fields read exactly `https://claude.ai/lti/launch`. The key's login and JWK fields use other addresses, so only these two match.